Time tracking in the Bonsai plugin for Claude does two things. It logs hours against either a project or a task, and it shows which of that time has not yet been billed. Bonsai's listing in the Claude marketplace says that every billable hour gets recorded "so none go unpaid," and it offers "Log 2 hours on the Acme project." as a request to try.